"Spend less, but the lesson plans must stay just as good" is the instruction handed to the developer of a teacher's planning assistant built on the Claude API. She assumes every saving means a weaker answer.

Five levers, called free wins, reduce Claude API spend without reducing output quality:

- prompt caching
- input-token hygiene, which includes a prompt audit
- loop hygiene
- output-token hygiene
- batch processing

She applies these before any tradeoff lever (budgets, effort, model choice, multi-model architectures), because tradeoffs give up intelligence for savings and free wins do not. They are safe to propose even though her project has no eval yet, although without an eval savings cannot be told apart from regressions. One caution concerns speed: batch processing adds latency, so where teachers wait on a reply she should report seconds beside dollars.